The brand-voice-enforcement skill is one of three skills in the Brand Voice plugin, which is listed in the Claude marketplace. Its job is to apply brand guidelines to content creation. The skill's description says that it should be used when a user makes a request such as "write an email", "draft a proposal", "create a pitch deck" or "write a LinkedIn post".